**Q: Could someone paste a complete Python example that calls Claude Opus 5.6, prints a header from the reply, and still ends up with the normal message object?**

This does it in three steps with the Anthropic Python SDK:

```python
import anthropic

client = anthropic.Anthropic()

raw = client.messages.with_raw_response.create(
    model="claude-opus-5-6",
    max_tokens=1024,
    messages=[{"role": "user", "content": "Hello"}],
)
print(raw.headers.get("request-id"))
message = raw.parse()
```

First, `with_raw_response.create` sends the request and returns the raw response instead of a parsed message. Second, `raw.headers.get("request-id")` looks up one HTTP header by name. Third, `raw.parse()` produces the `Message` object that `client.messages.create()` would have returned, so the rest of your code can treat `message` as usual. Both the header and the message come from a single Claude API call.